The IT lead at a fabrication plant asks whether Claude can build estimating models from files on a server overnight, with Fusion closed.

For path C2, where the rfq-to-quote skill of Claude for Manufacturing builds a model from a drawing, that will not work. Fusion must be open with the document active; there is no file-only path. The skill has Claude read `design-space-explore/reference/cad-adapter.md` first, which covers the create-from-scratch calls and the connector behaviors that lose calls or plant foreign geometry. The rules it ranks as most important are these:

- Every script defines `run(context)` and prints what it needs back.
- Inspection calls are `readOnly: true`.
- Each call stays under about 25 seconds.
- The Design workspace is active on every call.
- Fusion is open with the document active.

A C2 build therefore needs a running Fusion session in the Design workspace.